Two services make up a museum audio-guide generator. A signup service registers each museum with Anthropic, and a narration service calls Claude for the museums. Ingrid has to decide what access each service gets.

The registrations are Claude Platform user profiles, one per end customer, each with a `uprof_` ID. Creating them and using them have different credential requirements, both in the organization that serves the museums.

The signup service creates and manages profiles, starting with `POST /v1/user_profiles`. It needs an access token for that organization with the `workspace:developer` scope, for example from Workload Identity Federation, and the credential must also have the developer role or higher. An Admin API key isn't required.

The narration service only sends profile IDs on its requests. Any credential from that organization that can call the Messages API works for it.